**Need 20 seconds everywhere, 5 seconds on one health-check call. Python, Claude API. How?**

Use the `timeout` option twice. In the Anthropic Python SDK, non-streaming requests time out after 10 minutes by default. Setting `timeout` on the client replaces that default for all requests, and `with_options()` overrides it for a single request:

```python
from anthropic import Anthropic

client = Anthropic(timeout=20.0)  # 20 seconds for all requests

client.with_options(timeout=5.0).messages.create(
    max_tokens=1024,
    messages=[{"role": "user", "content": "Hello, Claude"}],
    model="claude-opus-5-6",
)
```

The float is a number of seconds. Two side effects matter for a health check: the SDK raises `APITimeoutError` on timeout, and requests that time out are retried twice by default, so the call can take longer overall than the 5 seconds of one attempt.